Standard or Premium? A city library's developer, who maintains a catalog-summary tool on Claude Platform, is filling out a budget request for a new Azure vault and must justify the tier. The vault will hold the library's own encryption key for Claude.

With customer-managed encryption keys (CMEK) on Azure Key Vault, the tier decides which key types are available:

| Key type | `--kty` | Size | Vault tier |
| --- | --- | --- | --- |
| AES, hardware-protected | `oct-HSM` | 256-bit | Premium |
| RSA, hardware-protected | `RSA-HSM` | 3072-bit or larger | Premium |
| RSA, software-protected | `RSA` | 3072-bit or larger | Standard or Premium |

Anthropic strongly recommends the hardware-protected 256-bit AES key for every new key, and AES requires Premium. That is the justification for the request. If only Standard is approved, CMEK remains possible, but software-protected `RSA` is the only type that a Standard vault supports.